Last month, a developer at a furniture marketplace attached a Deny policy to an IAM user to shut off long-lived keys for Claude on Amazon Bedrock. Today a teammate created another long-lived key in the console, and it writes product descriptions without any trouble.

The cause is where the policy is attached. These keys are long-term bearer tokens, also called Amazon Bedrock API keys. A policy that denies `bedrock-mantle:CallWithBearerToken` and `bedrock:CallWithBearerToken` for `LONG_TERM` tokens blocks only that user's tokens when it is attached to one IAM user. The Amazon Bedrock console creates a new IAM user for each long-term token it generates, so the teammate's token belongs to a user without the policy.

To cover later tokens, the developer can attach the policy as a service control policy (SCP) to a member account in AWS Organizations. There it applies to every IAM user in the account, new users included.